**Q: Some Messages API examples have `content` as plain text and others have it as a list of objects. Which one is correct?**

Both are. In the `messages` parameter, each message's `content` can be a single string or an array of content blocks, where every block has a specific `type`. A string is shorthand for an array holding one block of type `"text"`, so these two messages are equivalent:

```json
{"role": "user", "content": "Hello, Claude"}
```

```json
{"role": "user", "content": [{"type": "text", "text": "Hello, Claude"}]}
```

The string form is the shorter way to send plain text, while the array form states each block's type explicitly. The same rule holds for `messages` inside the `params` of a Message Batch request.